Enforcement posture, jurisdiction footprint and watched marks are what users most often revise after setting up Anthropic's ip-legal plugin, according to its cold-start-interview skill in the claude-for-legal repository. A quick change can be typed straight into the practice profile, which is plain text. To go through the whole interview again, the user runs `/ip-legal:cold-start-interview --redo`, and to re-check which integrations are connected, `/ip-legal:cold-start-interview --check-integrations`.